"Prompting Claude Sonnet 5.6" is a prompting guide written for one model, Claude Sonnet 5.6. It explains what to change in your prompts when you use that model. The guide is part of the prompt engineering documentation for Claude Platform and is available at https://platform.claude.com/docs/en/build-with-claude/prompt-engineering/prompting-claude-sonnet-5-6. The Claude Sonnet 5.6 migration guide links to it alongside the model's overview page and the page on changes from Claude Sonnet 5.5.